**Clearing saved "You should know" notes and known topics**

Recent notes from Claude Code's "You should know" mod (v2.1.287 or later), along with the topics you marked as known, are kept on disk. They go away automatically after no session has read or written their file for as many days as the `cleanupPeriodDays` setting specifies. To wipe them earlier, make sure no Claude Code session is running, then look in `~/.claude/plugins/store/` and delete the file whose name begins with `cc-plugin-you-should-know`.